A reviewer notices mismatched gaps and corner shapes across screens of a work-tracking app and wants a fixed set of values to check against. The Canopy specification in Anthropic's archived GitHub repository riv2025-long-horizon-coding-agent-demo, file `prompts/canopy/BUILD_PLAN.md`, provides such a set.

Spacing uses a 4px base unit, with standard steps of 8px, 12px, 16px, 24px and 32px. Border radii come in three sizes: small 4px, medium 8px for cards and dropdowns, and large 12px for modals. Buttons have five styles: primary with a #D4A373 background and white text, secondary with a white background and gray border, ghost with a transparent background, danger in #BC6C25, and disabled at opacity 0.5. Their default height is 36px, with 32px for small and 40px for large. A reviewer following the plan would flag a 20px gap or a 44px button as outside these values.